**Q: I'd love for Claude Code to open already knowing my branch, my uncommitted files and the issue I'm working on, and to give the session a sensible name too. Is that two hooks or one?**

One `SessionStart` hook handles both with a single JSON output. Put the briefing in `additionalContext` and the name in `sessionTitle`, both inside `hookSpecificOutput`:

```json
{
  "hookSpecificOutput": {
    "hookEventName": "SessionStart",
    "additionalContext": "Current branch: feat/auth-refactor\nUncommitted changes: src/auth.ts, src/login.tsx\nActive issue: #4211 Migrate to OAuth2",
    "sessionTitle": "auth-refactor"
  }
}
```

Claude Code adds the context string at the start of the conversation, before the first prompt. The title applies when the hook's `source` input, which says how the session started, is `"startup"`, `"resume"`, or `"fork"`.